A BI developer has a governed set of metric definitions and wants an agent to use them in a fixed order instead of improvising. What steps should she write down?

Anthropic's warehouse skill skeleton, published in the June 3, 2026 article "How Anthropic enables self-service data analytics with Claude," requires a four-step workflow for the semantic layer, the governed layer with joins, grain and filters baked in.

1. **Load** the semantic layer. The skill explains how in each runtime, with fallbacks.
2. **Discover** measures and dimensions by searching keywords.
3. **Compile + run**: build the spec, compile it to SQL and execute it.
4. **Fallback** to raw SQL via `references/*.md`.

The fourth step is conditional. It applies only if discovery finds no relevant metric or compilation fails, so in every other case the work ends at step three.